**When someone flips our agent to read-only, we replace the system prompt and delete the write tools from the array. Reasoning disappears right after. What's the supported pattern?**

Both swaps are in-place edits. On Claude API models with preserved thinking, Claude Fable 5.1 among them, each `thinking` block is bound to the `system` prompt, tool set and earlier messages that produced it, so changing either the prompt or the tool list on a mode switch breaks the match.

Go append-only, meaning nothing already sent changes. Withdraw the write tools with `tool_removal` when the mode starts, and re-offer them with `tool_addition` when it ends. Deliver the mode's instructions as an appended message and leave the system prompt alone. A plan mode gets the same treatment.